**The `/regex/` dialect in `expect:` for Claude Code plugin eval mocks**

A `/regex/` value in a mock's `expect:` input guard follows a restricted dialect that Claude Code checks when `claude plugin eval` (v2.1.269 or later) loads the suite. It allows literal characters, `.`, escapes such as `\d`, classes such as `[a-z]`, the quantifiers `*`, `+`, `?` and `{m,n}` on one character, escape or class, an optional leading `^` and trailing `$`, and only the flags `i` and `s`. Groups, alternation, backreferences, lookaround or other flags stop the case from loading: it scores 0, and the error names the pattern. Several exact values go in a list of literals.

```yaml
expect:
  code: '/^[a-z]{2,4}\d+$/i'
```